**I'm setting up a minimal build container for a Rust app that talks to Claude. What has to be in there for the `anthropic` crate?**

The Anthropic SDK for Rust (public beta, `anthropic` crate version 0.1.0 and later) has three requirements:

- Rust 1.94.1 or later.
- A C compiler, which the default TLS library needs.
- A tokio runtime, which the default HTTP client needs.

For a stripped-down image, check the toolchain version and confirm that a C compiler is present, since a Rust toolchain alone doesn't satisfy the default TLS library. The tokio requirement shows up in your application code: a simple program meets it by marking its async `main` function with `#[tokio::main]`, so that calls such as `client.messages().create(params).await?` run on a tokio runtime.